The computer use tool, which gives Claude screenshot, mouse, and keyboard control of a desktop, has stable status on these platforms: the Claude API, Amazon Bedrock, Amazon Bedrock (bedrock-runtime), Claude Platform on AWS, Claude Models on Google Cloud (Anthropic managed), Claude Models on Google Cloud (Google managed), and Microsoft Foundry. The tool version depends on the model, and the earlier `computer_20251124` version requires a beta header.